**Q: I'm fairly new to paginated APIs. After `first_page = client.messages.batches.list(limit=20)` in the Anthropic Python SDK, what are `data` and `last_id` on that object?**

Both attributes describe the one page that you are holding. `first_page.data` contains the items of the current page and nothing more; for this call, those items are Claude Message Batches. `first_page.last_id` is the cursor, the marker that records a position in the paginated list.

```python
first_page = client.messages.batches.list(limit=20)
print(len(first_page.data))  # items on this page only
print(first_page.last_id)    # the cursor
```

Don't treat `len(first_page.data)` as your total number of batches, because further pages may exist; `first_page.has_next_page()` checks for that. When you want every batch, skip both attributes and write `for batch in client.messages.batches.list(limit=20):`, which paginates automatically.